**In a Claude Code dynamic workflow, who handles things like filtering results or looping? Does the model do that?**

The script does. A dynamic workflow in Claude Code runs a JavaScript orchestration script that Claude writes for the task, and that script has three jobs. It spawns subagents, either in parallel or in stages. It keeps what those subagents return in variables. And it applies the logic that connects the steps, such as filtering, loops and verification passes, in plain code. So when a workflow fact-checks a report, the subagents supply the judgment on each claim, while the step that collects their results and sends them on to a verification pass is written in the script.